**Q: I want a talking video from QuickDesign but I'm no writer. Can't Claude just prompt "woman talks about the product" and let the model improvise the words?**

No. Once a spoken format is chosen, the QuickDesign CLI skill (`quickdesign` in anthropics/claude-plugins-community) tells Claude never to start generation without quoted speech in the prompt. The skill's reason is that a generic action prompt with no quoted line yields either a silent video or phonemes babbled by the model, and the credits are wasted. You don't have to write the lines yourself, though. If you supplied no script, Claude drafts 4-12 seconds of dialogue suited to your brief, shows it in the plan summary that comes before generation, and then proceeds.